Counsel at a manufacturer handles a dozen disputes at once and worries that notes from one case will turn up in another. In the litigation-legal plugin from Anthropic's claude-for-legal repository, matter workspaces are enabled by default, so every case gets its own workspace.

When workspaces are enabled and no matter is active, the privilege-log-review skill asks which matter the work is for. He can say `practice-level` or switch to a case:

```
/litigation-legal:matter-workspace switch <slug>
```

The skill then loads the active matter's `matter.md` for matter-specific context and overrides, and it writes outputs to that matter's folder:

```
~/.claude/plugins/config/claude-for-legal/litigation-legal/matters/<matter-slug>/
```

It never reads another matter's files unless `Cross-matter context` is `on`. Someone who works one case at a time and has turned workspaces off gets practice-level context instead.